An empty result from `docker ps --filter label=cma-server.sandbox` can be normal on self-hosted Claude Managed Agents with Docker Compose. To catch a running container, ask the agent to run `hostname` once more and check the list during its reply. The explanation is the sandbox container's lifecycle: roughly one minute after a turn finishes, the container exits, and the following message in that session brings up a fresh one.